A freelance developer maintains an inventory assistant for a chain of hardware stores. He points it at Claude Sonnet 5.6 (`claude-sonnet-5-6`), runs his tests, and the Messages API calls that worked on Claude Sonnet 5.5 now come back with a 400 error.

The line to look for is the thinking setting. His requests set `thinking.type` to `between_tools`, a value that skips up-front thinking, the reasoning Claude does before it answers. According to Anthropic's changelog entry of December 21, 2026, requests with that value return a 400 error on Claude Sonnet 5.6. The reason is that thinking is always on in Sonnet 5.6 and can't be turned off, a breaking change from Sonnet 5.5. Anthropic's fix is to set `thinking.type` to `adaptive`, a change it advises making before the switch to Sonnet 5.6.